**In my local test I set `histchars`, `HISTFILE`, and `INPUTRC` on the command line. What's the equivalent for a custom image on a self-hosted Claude Managed Agents server?**

Put them in the Dockerfile, add `TERMINFO`, and place all of these lines before any `USER` line:

```dockerfile
ENV histchars=
RUN printf '\nset disable-completion on\n' >> /etc/inputrc
ENV INPUTRC=/etc/inputrc TERMINFO=/etc/terminfo HISTFILE=/dev/null
RUN test -r /etc/terminfo/d/dumb
```

They let the shell behind the worker's `bash` tool run commands as the agent wrote them: `!` isn't treated as a history reference, completion doesn't consume tab characters, and no history file is read or written. The path `/etc/terminfo` fits Alpine with `bash` installed. On another base, use the directory that holds `d/dumb` in both places.